**Q: I've clicked all over and can't find the network settings for my Claude Code scheduled task. Where are they hiding?**

They belong to the task's cloud environment:

1. Go to claude.ai/code/routines and click the task.
2. Open the menu next to its name and select **Edit**.
3. Find **Cloud environment** below **Trigger**, or under **Advanced settings > General** if it isn't there.
4. Click the cloud icon showing the environment's name, such as **Default**.
5. Hover over the environment and click the settings icon on the right.

An organization-shared environment opens read-only here, so an Owner changes its network access from the **Cloud environments** page in admin settings. These steps don't apply under the unified HIPAA configuration. The feature is in research preview.